**Q: Claude Tag only speaks when it's tagged, right? So in my triage guidance I just need to list the answers I want it to give?**

That belief will leave a gap. Claude Tag reads a Slack channel's untagged messages and replies to some of them on its own, so a mention isn't the only thing that leads to a reply.

When you write triage guidance in the **Channel instructions** field on the channel's Configure page, name the cases to leave alone as explicitly as the answers. If the team handles a certain kind of request itself, state that in the instructions beside the standard answers.